Gustavo's analytics team has been pasting AWS access keys into a credential and replacing them every few weeks. The VM running their self-hosted Agent Proxy for Claude Code already has an instance profile, and he wonders whether sessions' requests could be signed with that.

They can. In an entry in the proxy's secrets file, he sets `identity: aws_credentials` in place of the `material` field that normally names a value's source. When a credential saved in the organization's settings uses the proxy's AWS identity, the proxy signs the request as that identity. It signs only for that entry's `allowed_hosts`, which must be exact hosts, and the secrets file may hold only one such entry. Since sessions can by default make any call the identity is permitted on those hosts, including writes, Gustavo applies the AWS permission limits first.